**Before I add the DirectBooker plugin to Claude, I'd like to know what it exposes. Which tools come with it?**

DirectBooker, the hotel search and direct-booking plugin, lists seven tools in the Claude marketplace:

- `hotel-search`
- `hotel-details`
- `hotel-availability-lowest-direct-rate`
- `hotel-lookup-by-name-and-coordinates`
- `hotel-lookup-by-google-place-id`
- `hotel-photos`
- `create-context`

Six of the seven names begin with `hotel-`, and `create-context` is the exception. Two are lookup tools, one named for a hotel name plus coordinates and the other for a Google place ID. The remaining `hotel-` tools are named for search, details, photos, and availability with the lowest direct rate.